Circleback, the Claude-powered meeting intelligence company, is credited with three results in Anthropic's case study about it. First, it saves customers hours each day while giving them peace of mind. Second, it lets companies swap siloed tools for a shared source of truth. Third, with Claude it created an overall quality and ease of use that TIME recognized as a top pick.